Ten minutes after disabling simulator use for his company, an Owner on an Enterprise plan walks past a developer's desk and sees Claude still tapping through an app on a simulated iPhone. He wonders whether the change was saved.

The delay is expected. The **Mobile simulators** toggle under **Organization settings > Claude Code**, which an Owner on a Team or Enterprise plan may see, turns off the iOS Simulator pane (public beta in Claude Code Desktop on macOS) and Claude's simulator tools, but a running app doesn't necessarily notice at once. If a member leaves the app open, Claude's simulator tools turn off the next time Claude Desktop checks for the change, which happens about once an hour. To apply it right away, the Owner asks members to quit Claude Desktop and reopen it.